A workspace-level block on `api.example.com` in Claude Tag can be overridden by a Bundle attached to a channel that allows the host, since Agent Proxy checks the channel level first in Anthropic-hosted environments. An audit for every exception covers four places:

- each Bundle's allow entries, including those for `*` and `*.example.com`
- each Bundle's credentials
- each channel's own Bundle, viewed in claude.ai because the API can't read it
- each channel's environment, which controls some requests that domain entries don't cover

Block and allow entries are managed with the Claude Tag API, in beta for Claude Enterprise organizations.